Nimbus Land, the Canadian app hosting plugin in the Claude marketplace, lets people who are new to it create an account at the moment they connect it to Claude. That account begins with a 14-day free trial. The trial includes $10 CAD of usage, and no card is needed to start it.